The libxcb packages are the fix that the Zoom plugin's `meeting-sdk/linux` skill gives for XCB build errors with the Zoom Meeting SDK for Linux. The skill traces those errors to missing X11 libraries. Its Ubuntu dependency command includes the libxcb packages along with the other development dependencies.

```bash
apt-get install -y build-essential cmake \
    libx11-xcb1 libxcb-xfixes0 libxcb-shape0 libxcb-shm0 \
    libxcb-randr0 libxcb-image0 libxcb-keysyms1 libxcb-xtest0 \
    libglib2.0-dev libcurl4-openssl-dev pulseaudio
```